**`evals/routing_accuracy.jsonl` in the support-desk example**

`evals/routing_accuracy.jsonl` is a small eval file in the support-desk example of the single-agent-loop-kit, an Anthropic GitHub repository. It measures which subagent the router picks first, has 8 inputs and has no runner. The plan written for the as-tool example run (audit date 2026-10-09) left it alone and did not use it to compare designs. The plan's stated reason was that "a single loop has no route to grade."